Everything created since a chosen date, such as cloud Cowork sessions from July 1, 2026 onward, can be listed with a GET request from a Claude Enterprise organization. It needs two headers: `x-api-key` with the Compliance Access Key, and `anthropic-version: 2026-10-21`. With cURL, `-G` and `--data-urlencode` place the encoded parameters in the query string.

```bash
curl --fail-with-body -sS -G \
  "https://api.anthropic.com/v1/compliance/apps/sessions/remote" \
  -H "x-api-key: $ANTHROPIC_COMPLIANCE_ACCESS_KEY" \
  -H "anthropic-version: 2026-10-21" \
  --data-urlencode "created_at.gte=2026-07-01T00:00:00Z" \
  --data-urlencode "limit=100"
```

The Compliance API parameter that supplies the starting date is `created_at.gte`.